Whether an Etsy product niche is worth entering is a question that Claude's Keyword Research for Etsy marketplace plugin has a dedicated skill for. The study looks at demand and competition in the niche, at the listings and shops that lead it, and at ideas for listings, drawing on either a quick free look or a report saved in MakeBox. The plugin's listing names this skill niche-report.